**Letting the host supply the credential for an SSH remote session**

Some credential kinds, such as gcloud sign-in on a Windows host, are refused when an SSH remote session starts in Claude Desktop on third-party (3P). One setup removes every such refusal and also stops Claude Desktop from sending an inference credential to the machine. Claude Code instead relies on a credential from the SSH account's environment or from whatever starts it, or on the account's application default credentials when the provider is Google Cloud's Agent Platform. That setup is having the host's launcher start Claude Code.